**Reading, editing or archiving a federation rule in Go**

To archive an organization's federation rule, a request goes to POST /v1/organizations/federation_rules/{federation_rule_id}/archive. Without the `/archive` suffix, GET on that path reads the rule and POST edits it. The Anthropic Go SDK asks for the rule's ID and a matching params struct in each case: `BetaOrganizationFederationRuleArchiveParams`, `BetaOrganizationFederationRuleGetParams` or `BetaOrganizationFederationRuleUpdateParams`. The result is always an `*anthropic.BetaFederationRule`. Look for the beta methods `Archive`, `Get` and `Update` on `client.Beta.Organization.Federation.Rules`.

```go
rule, err := client.Beta.Organization.Federation.Rules.Get(ctx, federationRuleID, getParams)
rule, err = client.Beta.Organization.Federation.Rules.Update(ctx, federationRuleID, updateParams)
rule, err = client.Beta.Organization.Federation.Rules.Archive(ctx, federationRuleID, archiveParams)
```